Server-side fallback is a beta feature of Claude Platform that handles refused requests within the Claude API itself. When the requested model refuses, the API retries the request on another model as part of the same API call. The caller receives one response from that single call. This retry happens on the server, which is where the feature gets its name, and it also works when the response is streamed.